**Softr connector: database and record tools**

The Softr connector for Claude includes a group of tools for databases and records in Softr, an AI app builder. The creation tools include `create_database`, `create_table`, `create_field`, `create_record` and `create_records`. The matching deletion tools are `delete_database`, `delete_table`, `delete_field`, `delete_record` and `delete_records`. The connector also has `aggregate_data`.